**We're moving to a new key. How do I swap the customer-managed key on an existing Claude workspace, or turn the feature off?**

Neither is possible in place. A workspace or organization that uses customer-managed encryption keys (CMEK) can't switch to a different key, and it can't go back to having none.

Your options depend on the product. On Claude Platform, create a new workspace with a different key, or with no key, and move your traffic to it. On Claude Enterprise, there is no way to change keys or stop using CMEK within the organization. If you only need fresh key material, rotate within the same key in your key management service, which needs no action in Claude.